**Q: What is Vibe AI in the Claude marketplace?**

Vibe AI is a plugin listed in the Claude marketplace that connects Claude to meeting records from Vibe Bot and Vibe Dot. The listing's tagline names four kinds of content: "Transcripts, summaries, action items, and memos from your Vibe Bot and Vibe Dot meetings". Once the plugin is added through the listing's "Add to Claude" link, a person can ask Claude about a past meeting, and the answer is drawn from their Vibe AI record. The plugin therefore covers both the full wording of a meeting, in its transcript, and the shorter forms, such as a summary or the action items that came out of it.